**Q: My understanding is that sub-agents help in Bolt's design system agent for two reasons, speed and a cleaner context. Is that accurate?**

That matches what StackBlitz has said. Bolt's design system agent uses custom sub-agents in the Claude Agent SDK to handle parallel tasks while keeping the main agent's context clean. Dominic Elm, StackBlitz's Founding Engineer, gave both reasons in Anthropic's case study on Bolt. On speed: "It helps with overall speed because you can parallelize things." On context: "Also, what the sub-agent does isn't polluting the main context window." These sub-agents serve a research phase that averages around 53 minutes and spans sources such as Storybook sites, GitHub repositories and Figma tokens.